**50 endpoints to health-check with Claude Opus 5.6 and programmatic tool calling. One code execution each, or all together?**

All together, where possible. Batch similar operations into a single code execution, so that one script in the code execution container (`code_execution_20260120` or later) makes all 50 checks. The model is not re-sampled between the tool calls inside one code execution, which lowers latency.

Batching does not relax rate limits: each tool call from code execution counts individually, under the same limits as regular tool calls. It also can't help a strictly sequential workflow in which Claude has to reason over each result before the next call, because the script cannot skip that model round trip.